Pacific Community Ventures (PCV), a Bay Area community development financial institution, uses Claude across its lending, research and data work. Its uses range from a voice survey tool that gathers candid feedback from workers to an underwriting co-pilot. The co-pilot was in early development in June 2026, when PCV's Chief Data Officer Sachi Shenoy and its CEO and President Bulbul Gupta sat down to talk with Anthropic.